**Q: How does a demand letter turn into a tracked matter in the litigation-legal plugin, and who decides?**

You decide. The checklist written by `/demand-draft` in Anthropic's litigation-legal plugin ends with a materiality call that has three fields. "Heuristic says" records the skill's default result, material or immaterial. "Reason" notes the basis, such as demand type, exposure or counterparty type. "Your call" holds the user's own decision, which is the one that becomes the record.

A material demand goes to `/litigation-legal:matter-intake` with `source: demand-letter` pre-populated from the demand's intake. An immaterial one gets no matter and remains a demand-letters record only.